**Cleaning up our tool definitions to stop dropped thinking blocks. Does the cleanup apply to sessions that are already open?**

As a rule, no, though there are some exceptions. With preserved thinking on the Claude API (Claude Fable 5.1, Sonnet 5.5 and later, among others), each `thinking` block's `signature` records the `system` prompt, the `tools` and the messages that came before it. The check can't tell a repair from a bug: a fix that alters `system`, `tools` or the opening message is an edit like any other, and it would invalidate the reasoning you're trying to save.

So let running conversations keep the `system`, `tools` and opening message from their last successful request, and use the corrected versions for conversations that start afterwards.